Finding companies that fit an ideal customer description means filtering by industry, size and geography. In the Apollo plugin for Claude Code and Cowork, those three become `q_organization_keyword_tags`, `organization_num_employees_ranges` and `organization_locations`, with `per_page` at 25. The `/apollo:prospect` skill sends these parameters in its company search step to the tool `mcp__claude_ai_Apollo_MCP__apollo_mixed_companies_search`.